**Q: I'm new to the initiating-coverage skill and confused by the chart list. It says 25 required charts, yet I see a chart_34. Why does the numbering jump?**

The gap holds the optional charts. In Task 4 (Chart Generation) of the initiating-coverage skill in anthropics/financial-services, the 25 required charts use numbers 01-18 and 28-34. Charts 01-18 cover stock price, revenue, company overview, milestones, org structure, products, customers, margins, free cash flow, operating metrics, scenarios, market size and competition. Charts 28-34 are the valuation set: DCF (discounted cash flow) sensitivity heatmap, DCF waterfall, trading comps scatter, peer multiples, valuation football field, price target scenarios and historical valuation multiples. That is 18 plus 7. Numbers 19-27 and 35 are reserved for the 10 optional charts, if you create them.